To format code with ruff in the Claude Cookbooks repository, a contributor runs `make format`, or `uv run ruff format .` directly. Linting uses `make lint` or `uv run ruff check .`. A format check combined with lint is `make check`, while `make fix` auto-fixes issues and formats; `uv run ruff check --fix .` does the auto-fix through uv. Tests run under pytest with `make test`, and `uv run pre-commit run --all-files` runs pre-commit across every file. The CLAUDE.md of anthropics/claude-cookbooks lists these as its development commands.